**Feeding both a filter and a review queue from a Claude risk score**

Routing a comment to automatic filtering or to a human reviewer requires a measure of how risky it is. The Claude API can supply one when the prompt contains the message, the unsafe categories and instructions for rating risk, and asks for JSON in return. The reply carries a risk level, the violated categories and an optional explanation:

```python
risk_level, violated_categories, explanation = assess_risk_level(
    comment, unsafe_categories
)
```

The surrounding system then chooses a path using `risk_level`. Anthropic's Python example of such a function is `assess_risk_level`.